A plant director asks what an overnight report is supposed to improve before she lets her team try it. For the morning-plant-pulse chain in the Claude for Manufacturing plugin (a reference implementation, not actively maintained), the skill names two metrics: OEE visibility and supervisor hours. Both are owned by the `daily-production-report` skill, the chain's second member. According to morning-plant-pulse, the scheduled delivery is what earns the supervisor hours, because the report exists before anyone builds it by hand. The skill says a supervisor otherwise spends sixty to ninety minutes assembling it from four or five exports. The plugin does not schedule itself, so the director's team needs the host to provide the trigger for that delivery.